**Pinecone plugin for Claude Code**

The Pinecone plugin is listed in the Claude plugin marketplace on claude.com. It integrates the Pinecone vector database directly into the Claude Code workflow. Its listing describes it as a toolkit for three jobs: managing vector indexes, querying data with natural language, and rapidly prototyping semantic search applications, meaning applications that search by meaning. According to the listing, all three can be done without leaving the editor.